**How "Write another sentence" gets its topic**

On its own, the follow-up "Write another sentence" names no subject. Claude can connect it to quantum computing when the same request also includes the opening question, "Define quantum computing in one sentence", and the reply Claude gave, marked as an assistant message. The three messages arrive at once, and Claude treats the last one as asking for more on the earlier definition. What makes this work in the Anthropic API is sending the complete conversation context with the request.